**The five-minute shader pause in Claude Desktop**

The Claude Desktop app stops a Claude Code mod's backdrop shader if it flashes or runs too slowly, and afterward it starts no shader for up to five minutes. The stopped shader can belong to any mod. During that time a backdrop in the Code tab shows only its `Svg`. For flashing, keep large changes in brightness or color under three a second. For slowness, simplify the shader. Once the shader is fixed, wait five minutes and start a new session.